An administrator at a property management company turned on logging of what employees type into Cowork. Days later he is surprised to find Claude's replies stored in his collector too, although he never asked for them.

This is the default in Cowork's OpenTelemetry monitoring, available on Team and Enterprise plans. Content capture is the setting that decides what content events carry in addition to metadata. By default, model response text is captured in two cases: when content capture includes `assistantResponses`, and also whenever user prompts are captured. Capturing prompts was therefore enough to bring in the replies.

The text appears in the `response` attribute of the `assistant_response` event, which requires Claude desktop app version 1.17377 or later. When model response capture is disabled, that attribute holds the literal string `<REDACTED>`.